Mandiant reports that attackers deliberately target edge and core network devices such as VPNs and routers, which typically lack endpoint detection and response (EDR) telemetry. Citing this in "Seven security projects for defenders to start now" (December 18, 2026), Anthropic's Michael Moore recommends bringing logs from those devices into the same pipeline as other logs, together with logs from hypervisors, SaaS applications, build systems and the organization's own AI agents.